Ama is hand-writing JSON-RPC messages to test a colleague's server. She wants to ask it which versions and features it supports, and she is stuck on what arguments the question needs.

In the Model Context Protocol (MCP) specification version 2026-07-28, that question is the `server/discover` request, and it takes no arguments of its own. Its `params` hold only the standard `_meta` object:

```json
{
  "jsonrpc": "2.0",
  "id": "discover-1",
  "method": "server/discover",
  "params": {
    "_meta": {
      "io.modelcontextprotocol/protocolVersion": "2026-07-28",
      "io.modelcontextprotocol/clientInfo": {
        "name": "ExampleClient",
        "version": "1.0.0"
      },
      "io.modelcontextprotocol/clientCapabilities": {}
    }
  }
}
```

Three keys appear in this `_meta`: the protocol version, here `2026-07-28`; the client's info, with a name and a version; and the client's capabilities, an empty object in this example. Ama puts her test tool's name and version into `clientInfo` and adds nothing beside `_meta`.